**Is `anthropic-version` optional on admin calls?**

*I assumed that header only mattered for model requests. Can I drop it when managing Claude Enterprise users and groups?*

No. Send the `anthropic-version` header on every Admin API user-management request, whether it concerns members, invites, groups or custom roles. Who adds it depends on your client. The SDK and the `ant` CLI send both the API key and the `anthropic-version` header for you, so set `ANTHROPIC_API_KEY` to your Admin API key and call them with no header code. In a cURL request you supply both yourself: the key goes in the `x-api-key` header, alongside `anthropic-version`.